**I've got my own PreToolUse hook and several custom skills in Claude Code. If I install a plugin that has its own, will mine get overwritten?**

Your configuration is left intact, and the plugin's components run next to yours. What that means depends on the component. Hooks stack: the plugin's PreToolUse hook and yours both fire, and neither one replaces the other. Your hook therefore does not stop the plugin's hook from firing, which is why you should read the plugin's details before installing.

Skills, agents and commands are namespaced under the plugin's name, so they never clash with yours. A plugin's skill, for instance, runs as `/plugin-name:skill-name`.